**Two callers, two sets of rules: direct and programmatic tool calls**

A custom tool on the Claude Messages API can be called by Claude directly or, with programmatic tool calling, by code that Claude runs. The `tool_use` block shows the difference: when its `caller` field names code execution, Claude's code made the call. This matters for async tools, where an application answers with a running result (`status: "running"`) and sends a late result when the work ends.

| | Direct call | Call from Claude's code |
| --- | --- | --- |
| Can be async | Yes | No |
| First answer | Running or final result | Final result only |
| Long work | Send a late result | Send a final result within about 4 minutes, the time that the code waits |

Suppose Claude's code calls `rebuild_index` and the rebuild won't finish in time. The application sends a final result saying that the work continues, and Claude gets the output from a later tool call. A late result for a different, async call may share the message. Here `toolu_07` is the programmatic call and `toolu_03` is an earlier direct call that has just finished:

```json
{
  "role": "user",
  "content": [
    { "type": "tool_result", "tool_use_id": "toolu_07", "content": "Rebuild still in progress. Check rebuild 41 later for the output." },
    { "type": "tool_result", "tool_use_id": "toolu_03", "content": "Backup finished: 18 tables copied" }
  ]
}
```

Neither block has a running status.

The situation can be avoided in the tool's definition. Give the slow tool this field, or omit the field entirely:

```json
{ "allowed_callers": ["direct"] }
```

Either choice makes Claude call `rebuild_index` directly, and the application is then free to answer with a running result.